**`zoom-general` in the Zoom plugin**

`zoom-general` is a cross-product Zoom reference skill. It lives at `partner-built/zoom-plugin/skills/general/SKILL.md`, inside the partner-built Zoom plugin of Anthropic's knowledge-work-plugins GitHub repository. Its description says to use it after the workflow is clear, when the work calls for shared platform guidance, app-model comparisons, authentication context, scopes, marketplace considerations or API-vs-MCP routing. The file treats itself as background: the plugin's workflow skills are preferred first, and `zoom-general` follows for shared guidance and routing detail.